Two editors at a trade magazine can open the settings screen for the same fact-checking agent, built on Claude Managed Agents. The developer wants the second save to fail if it is based on stale settings, and wants to choose how hard the model works.

Both needs relate to changes released on July 22, 2026. An `effort` level could be set on the agent's model configuration, passed inside the `model` object when the agent is created.

The `version` field also became optional when updating an agent. Supplying it gives optimistic concurrency: the update is checked against the version sent, and a mismatch returns a 409 error. Omitting it applies the update unconditionally. The settings screen therefore sends `version` with each save and, on a 409, asks the editor to reload. Leaving it out would let the later save go through unchecked.